**Anthropic's full refresh sample for Linked billing: four guards against a resend**

The full refresh sample is Anthropic's Python code for renewing a linked customer's OAuth tokens under Linked billing, part of Claude Platform OAuth (beta). A refresh replaces the refresh token that it sends, so the code avoids sending that token again unsafely. It takes a lock per connection (the record tying a customer's Claude organization to your user profile), saves a hold before sending, permits one quick second request at most, and retries only the write to your secret store. A comment above the first request states the rule:

```python
# Don't add retries: a late retry ends the customer's link.
```